**We reach Claude through more than one cloud. Where can I count on the thinking retention and caching behavior, and what's its ZDR status?**

Thinking context and caching, meaning which earlier thinking blocks a model keeps, how they count against the context window and what invalidates the prompt cache, has stable status. It is stable on each of these platforms:

- Claude API
- Amazon Bedrock
- Amazon Bedrock (bedrock-runtime)
- Claude Platform on AWS
- Claude Models on Google Cloud (Anthropic managed)
- Claude Models on Google Cloud (Google managed)
- Microsoft Foundry

It is also eligible for ZDR (zero data retention), with restrictions that apply to Covered Models. The details still differ by model: Claude Opus 5.6 keeps earlier-turn thinking by default, and Claude Haiku 4.5 doesn't.